**Q: Claude Code is up to date, but `/login` never offers to sign me in to Console without an API key. Why?**

The keyless Claude Console option (Claude Code v2.1.242 or later) is hidden in these cases:

- You run against a cloud provider, such as Amazon Bedrock, Google Cloud's Agent Platform, Microsoft Foundry, or Claude Platform on AWS.
- Any settings file sets `forceLoginOrgUUID`, or sets `forceLoginMethod` to `"claudeai"`.
- A managed settings source on your machine (the managed settings file, an MDM profile, or cached server-managed settings) exists but Claude Code can't read it, and no other managed source supplies a policy.
- You sign in from the terminal, `forceLoginMethod` is `"console"`, and no settings file sets `forceLoginOrgUUID`. Here the option stays hidden until you retry from the error screen after a failed sign-in.